A second-year associate has to pull together earlier lawsuits, their paperwork, past decisions and trial outcomes for a memo, and she wants to know which of those Claude could look up for her. The Trellis plugin in the Claude marketplace, which connects Claude to U.S. state trial court data, has a group of tools prefixed `Search-`. Eight of them deal with cases, documents, rulings and verdicts:

```
Search-search_cases
Search-get_case
Search-get_case_complaints
Search-search_documents
Search-get_document
Search-search_rulings
Search-get_ruling
Search-search_verdicts
```

Cases have three tools, including one for complaints. Documents and rulings each have a pair, one named `search` and one named `get`. Verdicts have a single tool in this group, `Search-search_verdicts`. All four kinds of material in her memo appear in the list.